A newsroom's archive service saves file identifiers in a database column and fetches the files later. One fetch fails with a complaint about the identifier's format. The developer checks the URL twice and confirms that this kind of file belongs on that path.

In the Claude Compliance API, a 400 `invalid_request_error` that begins `Invalid claude_file_id format` or `Invalid claude_gen_file_id format` means the ID in the path is not in a form the endpoint accepts. The first comes from `/v1/compliance/apps/chats/files/*` and the second from `/v1/compliance/apps/chats/generated-files/*`. When the endpoint is already the right one, the ID itself was truncated or altered.

The remedy is to copy the ID again from the response that returned it and send the request with that exact value. The error message quotes the ID it received, so comparing it with the original shows whether the database column cut it short.